**Projects, organizations and workspaces in Claude Models on Google Cloud (Anthropic managed)**

Three containers shape an account on Claude Models on Google Cloud (Anthropic managed), the offering in which Anthropic runs the Claude API and Google Cloud handles access and billing.

The outermost container is the Google Cloud project. Identity and Access Management (IAM) roles such as `roles/claude.user` are granted at this level.

Next comes the Anthropic organization. Every project has one of its own, so two projects never share an organization. A company that adds a second project goes through setup again there, beginning at step 2, which enables `claude.googleapis.com` and `anthropic-managed-claude.cloudpartnerservices.goog`.

The innermost container is the workspace. Setup leaves the new organization with exactly one, called the Default Workspace. Further workspaces are added in the Claude Console at **Settings > Workspaces**. That page also renames and archives workspaces, with one exception: the Default Workspace can be neither renamed nor archived.

Workspaces own resources. Each has a distinct workspace ID, and a request is made with one of those IDs. Files, skills, batches, Claude Managed Agents sessions and other workspace resources belong to whichever workspace the request named.

Ownership and access therefore follow different boundaries. A batch belongs to a single workspace, but a role reaches every workspace in the project where it was granted. An engineer who holds `roles/claude.user` on a project with three workspaces has that role in all three. A new workspace sorts resources without restricting who can use them. Teams that need separate access should each receive their own Google Cloud project, and with it a separate Anthropic organization.